# True or false? Four beliefs about Claude API errors

**"Any input that is too big returns 413."** False. The Claude API uses 413 `request_too_large` when the request body is over the maximum size or the image data is too large. A prompt that overflows the model's context window is reported differently, as 400 `invalid_request_error` with `prompt is too long`. A handler that watches only for 413 misses the second case.

**"A `temperature` between 0.0 and 1.0 is always safe."** False. That range is the rule on API version `2023-06-01`, where an invalid value draws a 400. API version `2026-10-21` returns a 400 whenever `temperature`, `top_p` or `top_k` is present, for every model. Some models also reject these parameters on their own: Claude Opus 5.6, Claude Sonnet 5.6, Claude Opus 5.5, Claude Opus 5, Fable 5/5.1/5.2, Opus 4.8 and Opus 4.7. Claude Sonnet 5.6 can accept a default value before version `2026-10-21`.

**"A request that clears the API's access check can't get a 403."** False, although the exception is rare. The model server can still deny such a request, and the response then reads `Access to this model requires an access grant your request does not have.`

**"A model ID has to be spelled exactly, but an alias is allowed."** True. Sending `claude-sonnet-4.6` where `claude-sonnet-4-6` is meant yields a 404 `not_found_error`. IDs should come from the models documentation, and an alias such as `claude-opus-5-6` is a valid value for `model`.